An application whose Claude request comes back refused partway through a turn has a fallback: handing the turn to another model. Its first duty is to leave the refused response's tool calls unexecuted. It can then inspect the `type` inside `stop_details.resumption`. A check for `available` won't match the type that can appear at a refusal, which is `available_on_other_model`, and further types may be added later. This field and the fallback come from Resumable Messages, a Claude API beta (header `resumption-2026-10-08`) that is also in beta on Claude Platform on AWS and Microsoft Foundry.